**What's inside `status` on `anthropic_beta_external_storage`?**

Four nested blocks: `active`, `available`, `draining` and `pending_configuration`. The `status` attribute is read-only in the Anthropic Terraform provider, so you read it from the External Storage resource (a bucket in your own cloud account that receives inference data from attached workspaces) and never set it in configuration.

The blocks don't all carry the same fields. `status.active` and `status.available` each have a boolean `healthy` and a string `last_checked_at`, both about the bucket's latest recorded check. `status.draining` has those two plus the boolean `removal_started`. The provider's reference lists no attributes under `status.pending_configuration`.